An operations analyst wants an agent that does its work on a fixed timetable, but she has never defined an agent in code and would like a simpler first step. Two Claude Managed Agents examples in the Anthropic Terraform provider's repository, anthropics/terraform-provider-anthropic, fit that sequence.

The first is `quickstart`, at `examples/managed-agents/quickstart/`, which creates an environment and an agent. The second is `scheduled-deployment`, at `examples/managed-agents/scheduled-deployment/`, which creates an agent that runs on a cron schedule. Both are complete configurations that can be copied and run, and both need an API key or profile for the target workspace.

She begins with the simpler one:

```bash
cd examples/managed-agents/quickstart
export TF_VAR_organization_id="<organization ID>" # `ant auth status` shows it
terraform init
terraform apply
```

Afterwards she repeats the steps from the `scheduled-deployment` directory to get the timed version.